Noor, a QA tester, has Claude click through a staging site. Her administrator put the browser tools on an allow list, yet page loads and typing still get checked.

That is expected in a Code session of Claude Desktop on 3P. A `permissions.allow` rule for a Claude in Chrome tool doesn't end the review: the Auto mode safety classifier still reviews calls such as a navigation, typing, or running a script. Where the classifier can't run, Claude Code asks the user, so Noor may see prompts. Claude Desktop 20.24353.0 or later runs Claude in Chrome calls without a review when the session is in bypass permissions mode. Earlier versions do that only after the built-in safety check, Claude Code's own Auto mode reviewer, ends.